**Running a fixed action instead of a normal turn in Claude Tag**

Sometimes you want Claude to perform one predictable action, such as restarting a session or muting a thread, rather than begin a normal turn. Claude Tag handles this with commands. You mention `@Claude` and put an exact, `!`-prefixed word right after the mention, as in `@Claude !status`. When the message matches one of those words, the fixed action tied to it runs and no normal turn starts.